The Files API, Claude Platform's feature for uploading a file once and referencing it by `file_id` in Messages API requests, is missing from two platforms: Amazon Bedrock and Google Vertex AI. On either one, neither half of the pattern is possible, so there is no file upload to obtain an ID and no content block with source type `"file"` pointing to it.